A legal journalist wants Justice Department announcements on one subject and is deciding between a department-wide stream and something more targeted. The Regulatory Source Catalog in the regulatory-legal plugin of Anthropic's claude-for-legal repository, written for the reg-feed-watcher skill, lists two open options. The DOJ main RSS feed carries all DOJ press releases across divisions, including the Civil, Antitrust and Civil Rights Divisions, so it has to be filtered client-side by topic. The Antitrust Division's feeds page lists several Atom/RSS URLs by content type, for press releases, speeches and statements of interest.

```
https://www.justice.gov/news/rss
https://www.justice.gov/atr/news-feeds
```

For antitrust speeches or statements of interest, the journalist picks a feed from the second page; for other divisions, the main feed with a topic filter does the work. The URLs were verified as of May 2026.